Expected resolution windows appear in the escalation guidance of the example deploy-rollout triage reference in Anthropic's On-Call Kit. A grant or config fix is expected to resolve the problem about 30 minutes from merge, and a template fix within one apply cycle. If the window is blown, the hypothesis is considered wrong, and triage goes back to the first checks with the receiver's log ruled in.